**Collecting several repository mounts into a Java list**

A Java list of GitHub repositories for one Claude Managed Agents session (beta) contains wrapped resources. First build a `BetaManagedAgentsGitHubRepositoryResourceParams` for every repository, giving its URL, mount path and token. Next pass each through the wrapper method and place the results in `List.of(...)` from `java.util.List`. That wrapper is `SessionCreateParams.Resource.ofGitHubRepository(...)`.

```java
var frontend = BetaManagedAgentsGitHubRepositoryResourceParams.builder()
    .url("https://github.com/org/frontend")
    .mountPath("/workspace/frontend")
    .authorizationToken("ghp_your_github_token")
    .build();
var backend = BetaManagedAgentsGitHubRepositoryResourceParams.builder()
    .url("https://github.com/org/backend")
    .mountPath("/workspace/backend")
    .authorizationToken("ghp_your_github_token")
    .build();

var resources = List.of(
    SessionCreateParams.Resource.ofGitHubRepository(frontend),
    SessionCreateParams.Resource.ofGitHubRepository(backend));
```